**Q: Is there a ready-made set of skills for MCP server development, or do I have to write my own?**

A reference set already exists. It is the `mcp-server-dev` plugin, found in the `anthropics/claude-plugins-official` repository on GitHub. The plugin provides three agent skills (portable instruction sets for AI coding assistants) that compose with each other when you build a Model Context Protocol (MCP) server:

- `build-mcp-server` is the entry point and routes to the other two.
- `build-mcp-app` adds interactive UI widgets that render inline in chat.
- `build-mcpb` packages a local stdio server with its runtime, so users can install it without Node or Python.